**Worked example: adding a repo and a connection to @Claude**

Suppose a user writes: "I want @Claude to work with one of our GitHub repos and a new connection. Should it have write access?" @Claude is the agent that responds to an `@Claude` tag in a connected chat surface, backed by remote Claude Code sessions.

**1. Match the skill.** The `config-guide` skill in the claude-tag-troubleshoot plugin fits this request. Adding a GitHub repo or connection and choosing between read and write access are both among its stated uses. The others are setting up @Claude, understanding agent scopes, agents and profiles, and seeing how configuration inherits across workspace and channels.

**2. Place the request in the model.** According to the skill, repos and connections, like presets and instructions, attach to agents, agent scopes and identity profiles. Together these form a small set of layered objects in the claude.ai admin settings, and what a session can see and do follows from that layering.

**3. Read the matching reference files.** Three apply here. `github-and-instructions.md` handles GitHub repositories, along with custom instructions. `connections-and-presets.md` handles presets, connections (OAuth / MCP) and the way to install one. `best-practices.md` handles read-only versus read/write access, plus profile layout and rollout.

**4. Suggest a check.** Once the configuration is explained, the skill allows Claude to propose running `debug-plugins`, the plugin's in-container diagnostic skill. The user should do this in a new Slack thread, and the purpose is to confirm that the change really took effect inside the container.